Self-hosted sandboxes are in beta on Claude Models on Google Cloud (Anthropic managed), with one practical gap in tooling. The `ant beta:worker` command isn't supported on this platform, and neither are the SDK worker helpers. A developer who wants a self-hosted sandbox there writes the worker themselves, coding it directly against the Environments Work endpoints.